**Q: Redshift Data API column metadata: what type names turn up, and how is nullability shown?**

The `ColumnMetadata` object in the Amazon Redshift Data API describes one column, and its `typeName` field holds the Redshift/Postgres type name. The `redshift-api` skill reference in Anthropic's claude-tag-plugins repository lists these values: `int2`/`int4`/`int8`, `float4`/`float8`, `numeric`, `varchar`/`bpchar`/`text`, `bool`, `date`, `time`/`timetz`, `timestamp`/`timestamptz`, `super`, `geometry`, `hllsketch` and `varbyte`.

Nullability is a number rather than a boolean. `nullable` is `0` for a NOT NULL column and `1` otherwise. A NOT NULL `int8` column named `id` begins like this:

```json
{"name": "id", "typeName": "int8", "nullable": 0, ...}
```